Every night at two, a reporting job at a wholesale bakery needs to call a Model Context Protocol (MCP) server. Nobody is awake to click through a sign-in screen, so the operations engineer has been logging in by hand the evening before.

For a program that authenticates on its own, MCP has the OAuth Client Credentials extension, identified as `io.modelcontextprotocol/oauth-client-credentials`. It provides machine-to-machine auth without interactive user login. The engineer needs both the job's MCP client and the server to declare support in the `extensions` field of their capabilities, since extensions are always opt-in. Support for this extension is tracked separately from the core MCP authorization features, so she checks the extension's specification and the `ext-auth` repository (https://github.com/modelcontextprotocol/ext-auth) for the latest implementation status before changing the job.